A sales operations analyst spends her day in browser dashboards and keeps switching windows to give Claude work. The Claude in Chrome side panel lets her start from the page she is on. Clicking the Claude icon in the Chrome toolbar opens the panel, and opening it starts a Claude Cowork session directly. Cowork is where Claude takes on a described task, and the panel has no selector for switching between chat and Cowork, so she doesn't need to pick "Cowork" first.

Cowork in the side panel is available on all paid plans: Pro, Max, Ultra, Team, and Enterprise. Her company is on Enterprise, which adds a condition: an owner needs to enable both Claude in Chrome and Cowork in the cloud, the mode in which Claude's work runs on Anthropic's servers. She should ask an owner to turn on both.